One of four helper agents in a home renovation estimator keeps producing odd plumbing quotes, and the developer has been asking every agent to prefix its messages with its name so the output can be sorted afterward.

Claude Managed Agents, which is in beta under the header `managed-agents-2026-04-01`, already keeps the agents apart. In multiagent orchestration, where one agent coordinates others within a single session, each agent works in a session thread with its own isolated context. Every session thread has an event stream of its own.

The developer can list the session's threads, find the one that belongs to the plumbing helper, and read that thread's events. If the helper is going down the wrong path, its thread can be interrupted, and it can be archived once it is no longer needed. Tool permissions can also be handled across threads.